Storing a prompt for an hour costs more than storing it for five minutes, $20 against $12.50 per million tokens, and both exceed the $10 base input rate. The saving arrives on reuse, when the cached tokens are read back at $1 per million, or 10% of base input. These prompt caching prices are for Claude Mythos 5; the read percentage differs on some other Claude models.